Reminder emails from a museum's back-office app keep asking curators' IT liaison to sign off items that offer no way to be signed. The app picks every entry rated `not_attested` from the Security posture results of Claude Platform's Compliance API. Manual controls depend on an attestation, a person's recorded sign-off, and these statuses are specific to them:

| `status` | Meaning | `rating` |
| --- | --- | --- |
| `attested_completed` | Completed (`completed`) is in effect | `passed` |
| `attested_accepted_risk` | Accepted risk (`accepted_risk`) is in effect | `passed` |
| `not_attested` | No attestation is in effect | `not_attested` |
| `attestation_not_enabled` | Nobody can attest | `not_attested` |

The last two share a rating, which is the source of the pointless reminders. Filtering on `status` equal to `not_attested` leaves out controls that nobody can attest to. The Security posture page also separates them, showing `attestation_not_enabled` as Descriptive rather than as Not attested.